**Which Anthropic brand color goes where**

For primary text and dark backgrounds, Anthropic's palette calls for `#141413` (Dark). Light backgrounds, and text placed on dark, take `#faf9f5` (Light). Secondary elements use `#b0aea5` (Mid Gray), while subtle backgrounds use `#e8e6dc` (Light Gray). These four hex codes are the "Main Colors" in `brand-guidelines`, a skill of custom instructions for Claude that Anthropic included as an example in its article "How to create Skills" on November 19, 2025.